Post-meeting storage and retry behavior can get left out of the plan for a Zoom meeting bot, and forgetting them counts as a common mistake in the guidance that the partner-built Zoom plugin gives Claude. The plugin is in Anthropic's `anthropics/knowledge-work-plugins` GitHub repository, and this warning is the third item under Common Mistakes in its `/build-zoom-bot` skill.